Supported models for the Claude Managed Agents session event stream, a beta feature, are identified by these IDs:

`claude-fable-5-2`, `claude-mythos-5-2`, `claude-fable-5-1`, `claude-mythos-5-1`, `claude-fable-5`, `claude-mythos-5`, `claude-mythos-preview`, `claude-opus-5-6`, `claude-opus-5-5`, `claude-opus-5`, `claude-sonnet-5-6`, `claude-sonnet-5-5`, `claude-sonnet-5`, `claude-haiku-5-5`, `claude-haiku-4-5-20251001`, `claude-opus-4-8`, `claude-opus-4-7`, `claude-opus-4-6`, `claude-sonnet-4-6` and `claude-opus-4-5-20251101`.

Two IDs in the list carry a date suffix, namely `claude-haiku-4-5-20251001` and `claude-opus-4-5-20251101`.